The dcf-model skill in Anthropic's financial-services repository requires every cell of its sensitivity tables to be populated with a formula that recalculates the full Discounted Cash Flow (DCF) valuation for that combination of assumptions. Typically this means 3 tables of 25 cells each, or 75 formulas. Claude is told to write them programmatically, using loops in openpyxl (the Python library) or in Office JS. Placeholder text, linear approximations and steps left for someone to do by hand are all ruled out.